Spark is Common Room research that the Common Room plugin's contact-research skill reads through the Contact property `sparkSummary`. It gives a contact's professional background, influence signals and a persona, which is one of Champion, Economic Buyer, Technical Evaluator, End User or Gatekeeper. When the user asks how a contact's engagement has changed over time, the skill has Claude request `recentSparkSummaries` as well.